A fintech startup tracks engineering spend per project. An engineer insists that his laptop coding sessions belonged to a project, yet the internal dashboard lists some of that cost as unassigned.

The dashboard reads the Usage and Cost Analytics API grouped by project (beta, header `analytics-usage-cost-2026-08-24`). Some usage from Claude Code or Cowork on a person's own computer is reported with no project ID if it's for a project that the person can't open. The project might be deleted, outside the organization, or another person's private project.

The dashboard's developer can ask the engineer whether he can open the project in question. If he can't, this rule may explain the gap. The row with a `null` `claude_project_id` is expected. In a report grouped by both project and project tag (a label on a project), that row has no tag value either.